**Q: My parser casts every Claude org settings change to true/false, and it crashed on the skill publishing one. Isn't that just an on/off switch?**

No. The Claude.ai organization skill publish policy is not a boolean. In the Compliance API's `GET /v1/compliance/activities` response, a change to it appears in the `updates` array of a `ClaudeOrganizationSettingsUpdated` activity with `type` `"claude_ai_skill_publish_policy"`. Each value field holds one of four strings, `"off"`, `"open"`, `"review"` or `"unspecified"`, or null:

```json
{
  "type": "claude_ai_skill_publish_policy",
  "previous_value": "open",
  "current_value": "review"
}
```

`previous_value` is the policy immediately before the change, and `current_value` is the policy immediately after it. Both fields are optional. Model them as a nullable enum, and keep the string `"unspecified"` distinct from null when you parse.